Keeping goals moving is one of the jobs Claude takes on with HR data connected, and several named tools support it. They include `get-goal-aggregate`, `get-goals-aggregate-v1_2`, `get-goals-filters-v1_2` and `get-alignable-goal-options`, together with `create-goal`, `create-goal-comment`, `close-goal`, `delete-goal` and `delete-goal-comment`. All nine appear in the tool list of the BambooHR listing in the Claude marketplace.